# Decision guide: `matcher` or `if` in a Claude Code hook

Claude Code offers two filters for a `PreToolUse` hook, the hook that fires before a tool call executes. The `matcher` belongs to a group of handlers and is tested against the tool name. The optional `if` belongs to a single handler and narrows further.

**The hook should see every tool call that fires the event.** Omit `matcher` or set it to `"*"`, and add no `if`. The group then activates on each occurrence of the event, and all its handlers run.

**The hook concerns one tool.** Name it in the matcher. Note that `"Bash"` takes in Monitor commands along with Bash tool calls.

**The hook concerns certain commands of one tool.** Add `if`. This macOS/Linux configuration starts the script only for Bash subcommands matching `rm *`, so `npm test` costs no process spawn:

```json
{
  "hooks": {
    "PreToolUse": [
      {
        "matcher": "Bash",
        "hooks": [
          {
            "type": "command",
            "if": "Bash(rm *)",
            "command": "${CLAUDE_PROJECT_DIR}/.claude/hooks/block-rm.sh",
            "args": []
          }
        ]
      }
    ]
  }
}
```

**The hook concerns certain commands of several tools.** Widen the matcher and write one handler per tool, since an `if` rule names a single tool. On Windows, use the matcher `"Bash|PowerShell"` with two handlers that run the same script:

| Tool | Handler's `if` |
| :- | :- |
| Bash | `"Bash(rm *)"` |
| PowerShell | `"PowerShell(Remove-Item *)"` |

The `if` rule decides only whether the script starts. Inspecting the full command and choosing whether to deny it remains the script's job.